**Q: What was Intercom planning to have its Fin support agent do next, beyond answering questions?**

According to the Claude customer case study on Intercom, the company's next frontier was enabling Fin to handle complex tasks autonomously. Fin is Intercom's customer service AI agent, powered by Claude. The two examples given were processing refunds and managing account changes, tasks where the agent acts on a customer's behalf instead of only supplying information. Pedro Tabacof, Staff Machine Learning Scientist at Intercom, described the expected effect in the same case study: "This capability to handle complex workflows autonomously will take us from 50% average resolution rates to potentially 80 or 90%." Those higher figures were his projection.